# How to choose a recording from Code with Claude San Francisco

Anthropic published 19 recordings after Code with Claude San Francisco (May 6, 2026) finished. They are on the event page at claude.com/code-with-claude/san-francisco, which lets a viewer pick a track. The titles and speaker lists below can guide a choice.

- **To begin where the program began,** watch the opening keynote, which was delivered by Anthropic staff.
- **To hear Dario Amodei and Daniela Amodei,** open "A conversation with Dario Amodei & Daniela Amodei." Anthropic's Ami Vora also took part in it.
- **For Claude Code,** choose "What's new in Claude Code," presented by Dickson Tsai of Anthropic.
- **For Claude Managed Agents,** two titles name the product. Anthropic's Jess Yan and Lance Martin gave "How to get to production faster with Claude Managed Agents." Arnab Bose of Asana gave "Building with Claude Managed Agents and Asana AI teammates."
- **On agent memory,** the matching title is Mahesh Murag's "Memory and dreaming for self-learning agents."
- **For a talk with a GitHub speaker,** select "Caching, harnesses, and advisors: Building on Claude at GitHub scale," in which Mario Rodriguez of GitHub presented with Brad Abrams of Anthropic.
- **To see coding done live,** pick the session with Boris Cherny and Jarred Sumner, both of Anthropic.

Another Anthropic talk from the day, "The expanding toolkit" by Lucas Gonzalez, is also among the recordings.